Three partners at an accounting firm interviewed the same applicant. One gave her seven out of ten, another a B plus, and the third wrote "pretty good". They want ratings that can be compared next time.

The scorecard in the interview-prep skill is meant for this. The skill is part of the human-resources plugin in Anthropic's GitHub repository anthropics/knowledge-work-plugins, and it has Claude create structured interview plans. Its scorecard rates each competency, meaning a key ability for the role such as communication or problem-solving, on a consistent 1-4 scale. It includes clear descriptions of what each level looks like. This follows the skill's design principle that interviews be scored: "Use rubrics, not gut feelings".

The partners can ask Claude for a "scorecard for" the role, one of the skill's trigger phrases, and then each rate every competency from 1 to 4.